Claude Cowork gives Claude two ways to use the web: a browser built into the Claude Desktop app, and the user's own Chrome browser through the Claude in Chrome extension. A Team or Enterprise organization can enable one, both, or neither. The built-in browser needs Claude Desktop open and online, and Claude in Chrome needs the extension installed in the user's browser.